**Why an email address may be missing from a Jira user**

A user returned by the Jira Cloud REST API may come without an `emailAddress`. Emails stay hidden unless the person has chosen to make theirs public, so any code that depends on the field being there is unsafe. According to the endpoint reference in the `jira-api` skill of Anthropic's Jira plugin (GitHub repository anthropics/claude-tag-plugins), the value that identifies a user throughout the API is `accountId`.